**Q: Is there a way to tell Claude how much budget a job has, so that the model itself plans around it? I'd like it to be aware of the limit while it works.**

Task budgets on Claude Platform are built for that. A task budget is visible to the model, and the model paces itself to it. The feature works on supported models and uses a beta header, so verify that your model is supported and send the header with your Claude API request. Before choosing a size, read two parts of Anthropic's task budgets documentation: what a task budget counts, and what happens when the budget runs out.